# Plugins that run code in Claude for Government

A plugin is a package that changes how Claude works. It can add skills, slash commands and sub-agents. It can also carry hooks, which its author sets to run automatically at defined points in a session, and it can declare MCP servers of its own. Tenant administrators and organization owners deliver plugins from the **Plugins** card under **Settings > Config** in the Claude for Government admin portal.

Hooks and MCP servers are two ways a plugin can execute code on a member's machine. The upload preview flags such a package with a **Runs code** marker. The warning does not disappear once the upload is done, because the plugin's row on the **Plugins** card goes on showing it.

A marked package is not added until the administrator confirms that they trust it. When the upload is a marketplace archive, meaning one file that holds several plugins, a single confirmation applies to all the marked plugins in that batch. The marker does not replace review. Administrators are responsible for whatever they distribute to members, so they should read the contents of each plugin before uploading it, including plugins that carry no marker.

An MCP server that a plugin declares can be local or remote. Claude Desktop can run a local one on the member's machine, and it can connect to a remote one. When a declared server fails to start or to connect, three settings are the ones to check: **Let members add their own connectors**, **Member-added connectors** and **Blocked connectors**.